A company-distributed plugin in Claude Cowork, meaning one published through the organization's private marketplace of approved plugins, gives teammates two kinds of control and withholds a third. They can use it. They can turn it off, unless it was published as Required, in which case it stays on. They cannot edit it. Updates come from whoever maintains the plugin.